**Slack drafts that appear without an approval prompt**

A draft can show up in a user's own Slack although Claude never requested approval. Claude Desktop v20.12914.0 made that the behavior on 2026-12-31 for third-party (3P) deployments, in chats and tasks on the user's computer when the permission mode is not Auto. Actually sending continued to require a prompt. An organization that wants a question before drafts as well uses `toolPolicy` to assign `ask` to `slack_send_message_draft`.